# Worked example: from diagnostic checklist to GitHub issue for a Claude connector

Priya is testing her MCP server as a custom connector on claude.ai, and sign-in keeps failing. Before filing anything with Anthropic, she runs the diagnostic checklist, which is ordered the way Claude proceeds through a connection.

1. Public DNS resolution passes.
2. Public reachability passes.
3. No redirect to another host appears.
4. Her edge logs show no WAF (web application firewall) block.
5. Discovery metadata makes her pause. Her authorization server metadata has no `registration_endpoint`, which is used for Dynamic Client Registration (DCR), and it lacks `"client_id_metadata_document_supported": true`, which signals Client ID Metadata Documents (CIMD). One of the two is normally expected, but her connector uses pre-registered credentials, the third accepted option. The rest of her metadata checks out.
6. The cross-host hint does not apply, because both servers share one host.
7. She reproduces the failure and collects the reference ID, which starts with `ofid_`.

With no cause found, she opens an issue at https://github.com/anthropics/claude-ai-mcp/issues, the `anthropics/claude-ai-mcp` tracker. Her report lists the `ofid_` ID, the server URL, and what her server-side logs recorded during the attempt. She files it right away: the ID lets Anthropic trace the precise failure internally, and it is time-limited.

Later the connector signs in, but one tool returns an error. Priya finds no `ofid_` value this time, because tool-call failures do not have one. After her own checks turn up no cause, her second report gives the tool name, the failure time in UTC, and the connector URL.